An equity analyst covering insurers is skeptical of AI announcements that report only time saved. She wants to see whether faster processing at AIG came with more business quoted and more business actually written.

Anthropic's AIG case study, "Reinventing commercial underwriting," lists three headline results for AIG Lexington's Middle Market Property business, which it calls a large and fast-growing area of the company. As of March 31, 2026, quoted submissions were up 30%. Time-to-quote, the time it takes to get a quote out, was down 55%. Submissions bound, the ones that became coverage, were up 40%. The last number speaks to her question, since it goes beyond speed. In her note, the analyst should date all three figures to March 31, 2026, credit them to Anthropic's case study, and tie them to that one business and not to AIG as a whole.